The Zoom plugin is a partner-built Claude plugin in the GitHub repository anthropics/knowledge-work-plugins, made for planning, building and debugging Zoom integrations. Its video-sdk skill includes a guide titled "Live Transcription", which describes itself as a complete guide to implementing live transcription in the Zoom Video SDK for Web. The guide lists two prerequisites. Live transcription must be enabled on the Zoom account, and the session must have the live transcription feature available.